A restaurant reservation system in Java needs Claude to check table availability. Its developer would rather explain the lookup's purpose and arguments beside the Java fields than in a separate JSON file.

That is how the tool runner in the Claude Java SDK (beta) works. A tool is a `BetaRunnableTool`, which joins an input class to a function executed whenever Claude calls the tool. `@JsonClassDescription` on the class supplies the tool's description, and `@JsonPropertyDescription` on each public field describes that parameter. Both annotations are imported from `com.fasterxml.jackson.annotation`.

```java
@JsonClassDescription("Check whether a table is free")
static class CheckTable {
    @JsonPropertyDescription("Date and time of the booking")
    public String slot;

    @JsonPropertyDescription("Seating area, e.g. terrace")
    public String area;
}

BetaRunnableTool checkTable = BetaRunnableTool.of(
    CheckTable.class,
    input -> BetaToolResultBlockParam.Content.ofString("Free at " + input.slot));
```

`BetaRunnableTool` itself comes from `com.anthropic.helpers`.